A new hire on a mobile banking team cloned the repository yesterday, and her lead can't find her usage in the team's Claude Code costs. In the Claude apps gateway's audit log, her `spend.metered` events, which record each request's tokens and cost, have neither a `billing_group` field nor a `billing_group_ignored` field.

With both fields missing, the lead has three things to confirm. First, `attributionProject`, the Claude Code setting that names her group, must be set, for example in `.claude/settings.json`:

```json
{
  "attributionProject": "payments"
}
```

Second, her machine must run Claude Code v2.1.327 or later. Third, she must trust the repository's folder, because a repository settings file like this one applies once the folder is trusted. If all three hold and she signed in before the admin set `billing_group_tag` on the gateway, she should run `/login`.